**Q: I set `CLAUDE_CODE_ACCESSIBILITY=1` to get screen reader mode in Claude Code, yet menus still use arrow keys and the spinners are still there. Why?**

That variable is easy to mix up with the right one, but it is a different, unrelated setting. `CLAUDE_CODE_ACCESSIBILITY=1` keeps the terminal cursor visible for screen magnifiers, and it does not turn on screen reader mode. For a screen reader, use one of these methods on Claude Code version 2.1.181 or later:

- Run `claude --ax-screen-reader` for one session.
- Set `CLAUDE_AX_SCREEN_READER=1` for every session in a terminal.
- Add `"axScreenReader": true` to `~/.claude/settings.json` to enable it permanently.

The first line of the session then announces that screen reader mode is on.